**Subscription and seat activity types**

`subscription_started` is the Claude Compliance API activity type for a new Team or Enterprise subscription, and `subscription_upgraded` marks a plan upgrade such as Team to Enterprise. `subscription_renewed` marks a renewal. `subscription_cancellation_scheduled` means that cancellation was scheduled for the end of the billing period, and `subscription_resumed` means that a scheduled cancellation was reversed. `subscription_quantity_updated` covers the contracted seat quantity. `seat_tiers_purchased` records seat tiers purchased or upgraded on a subscription, and `seat_tier_changes_cancelled` records cancelled scheduled seat tier downgrades. All work in `activity_types[]` on `GET /v1/compliance/activities`.

```
GET /v1/compliance/activities?activity_types[]=subscription_upgraded
```